The person who manages a firm's market-data subscriptions hears that a new research agent will use them. She wants to know which components connect, whether they can change anything, and whether they also read outside reports.

In the `market-researcher` managed-agent template in Anthropic's GitHub repository anthropics/financial-services, the connections belong to the middle of three isolation tiers. That tier consists of the `comps-spreader` worker and the orchestrator. It has CapIQ and FactSet connectors, and both are read-only. Its tools are `Read`, `Grep`, `Glob` and `Agent`.

This tier does not touch untrusted documents, which in this template means third-party reports and issuer materials. Those are handled by a separate worker, `sector-reader`, which has no connectors. The third tier, `note-writer`, has no connectors either, so `comps-spreader` and the orchestrator are the only place where her two data services are attached.